To flag the active tab in a state report, Anthropic's example Python driver for Claude's browser use tool (beta toolset) compares each tab's ID with the ID its backend holds as active: `active=tab.id == self.backend.active`. The state report is the driver's list of open tabs and recent changes. Alongside that boolean, every entry in the list gives the tab's ID as `tab_id`, its `title`, and its `url`. The Python SDK type that holds these four values is `BetaBrowserStateTabEntryParam`, found in `anthropic.types.beta`.